The InfoTrack plugin, according to its listing in the Claude marketplace, gives users access through Claude to a search platform for legal, property and compliance matters in Australia. The listing describes the platform as "Australia's leading legal, property, and compliance search platform". The word "leading" is the listing's own characterisation of the platform.